**What goes in the Sentry form fields? We run our own Sentry.**

*Adding Sentry in Claude Tag. There's a token box and a websites box that's already filled in. Our Sentry isn't on sentry.io, though, so should I leave it?*

Change it. The Claude Tag connect form for Sentry has two fields. "Claude's auth token" takes the API key from Sentry. "Allowed websites" comes preset to `sentry.io`, which is right for teams on Sentry's hosted service. Because yours is self-hosted, put your own Sentry hostname there in place of `sentry.io`. The token field works the same in both cases; an internal-integration token is the preferred kind.